Someone whose plugins sit at a local path, at a URL, or in an arbitrary Git repository can add that location as a marketplace in Claude Code, which also understands GitHub shorthand. The account side, serving claude.ai chat and Cowork, is narrower for self-added marketplaces: GitHub and GitHub Enterprise repositories qualify, while GitLab and Bitbucket repositories qualify when they are public. Separate rules govern the repositories an organization syncs for distributing plugins.